**Web tools off and the `auto` policy in example agents**

Web tools disabled unless the agent requires them, plus a permission policy of `auto`: these two choices became the pattern in a set of Managed Agents examples on October 5, 2026. The update shipped with Claude Code 2.1.290, and the examples it touched were the ones in the `claude-api` skill.